Rogo's Claude Marketplace listing says the platform helps users prepare for critical decisions. Rogo is a finance research platform powered by Claude, and the listing names four ways it supports that preparation: streamlining deal work, diligencing opportunities, answering investment questions, and getting up to speed before meetings.